**If the Access Transparency log ever shrank or forked, would `axt-verify` give me something I can show people?**

Yes. It exits with status `1`, a verification failure. When the transparency log (in beta) shrank, or cannot prove it extends the checkpoint you saved, the output includes both checkpoints and the proof, so the evidence stands alone. When two signed checkpoints have the same tree size but different root hashes, the output includes both checkpoints.

Status `1` also covers a checkpoint (the log's signed summary) that:

- has the wrong origin;
- lacks a valid signature from any one of the keys built into your release;
- isn't a well-formed signed note, for instance because its root hash is not 32 bytes.